tinyshop's `RULES.md`, in the sample data of Anthropic's claude-cookbooks repository, has a single rule under its "API" heading, rule 28, which maps errors to status codes. Bad input answers 400, a forbidden action answers 403, an unknown id answers 404 and missing stock answers 409. The rule adds that none of these ever answers 500.